**Specificity in Prompts for Claude**

Among the techniques for getting better results from Claude, stating exactly what you want is one of the most effective. A specific prompt supplies clear guidelines or steps that point Claude toward the output you have in mind, so the important choices are not all left to the model's interpretation. Both the quality of each response and the consistency across responses improve as a result.

Consider the instruction "write a short story about a character who discovers a hidden talent." Nothing in it fixes the length, so the result might run 200 words or 2,000. The cast is open too, and could be a single character or five. Even the subject is unsettled, since any kind of talent discovery would satisfy the request. Claude has countless valid directions and no target to aim for.

Two main approaches narrow that range.

*Output quality guidelines* are a list of qualities that the finished response should have. They describe the product of the work, and they give the prompt author control over four things: how long the response is, how it is structured and formatted, which attributes or elements it must include, and what tone or style it takes.

*Process steps* are specific steps for Claude to follow. They describe the route to the answer. This approach is particularly useful when Claude should work through a problem systematically, or weigh several perspectives, before it settles on a final answer.

The distinction is between what the output looks like and how Claude gets there. A line that caps a story's word count is a guideline. A line that asks Claude to brainstorm options and then choose among them is a process step.